**Q: I assume policy-monitor drafts edits from our real privacy policy rather than from the summary in its config. Correct? And what does it load from the config?**

Correct. The privacy-legal policy-monitor skill in anthropics/claude-for-legal treats the commitments in the plugin's config CLAUDE.md as a summary and the actual privacy policy document as authoritative for suggesting edits.

It loads three sections of that config file. `## Regulatory footprint`, under `## Who we are`, gives the regimes in scope, such as GDPR, CCPA/CPRA and other state consumer privacy laws, GLBA, HIPAA, FERPA, COPPA, VPPA and CPNI. `## Privacy policy commitments` holds the commitments extracted from the published policy. `## Outputs` gives the outputs folder path, the policy document location and the last sweep date.